# Troubleshooting: the Claude Desktop preview server stays stopped when its port is busy

**Symptom.** In the Code tab of Claude Desktop, the port named in a `.claude/launch.json` entry is already in use, and the dev server does not start.

**Expected behavior.** The `autoPort` field governs port conflicts. With the field unset, which is the default, the server normally gets the next free port.

**Cause.** One combination is an exception. With `autoPort` unset and the preferred port taken, the server stays stopped when all three conditions hold:

1. The server starts through an `npm`, `yarn`, `pnpm` or `bun` script.
2. That script hardcodes the preferred port, or Claude can't inspect the script.
3. The port isn't passed in `runtimeArgs`, the argument list for the start command.

**Fixes.** Choose one of these:

- Free the port.
- Remove the hardcoded value from the script.
- Change `port` in the entry to match the script.

Adding `"autoPort": true` looks like a shortcut, but it works only for a script that reads `PORT`.

**Prevention.** Have the server take its port from the `PORT` environment variable, which carries the assigned port. When Claude moves a server to another port, it also rewrites a `--port` or `-p` value found in `runtimeArgs` so that it matches.

**If you see a question instead.** Versions of Claude Desktop before v2.37337.0 handle an unset `autoPort` differently. They don't move to the next free port. Claude asks whether the server needs that exact port, then saves the answer in `launch.json`.